**Q: We're leaning toward an EOR (employer of record), so I assume Finance has nothing to do in the international-expansion plan. Is that right?**

That assumption is mistaken. The international-expansion skill in Anthropic's employment-legal plugin requires Finance/Payroll before the first paycheck. Finance must identify a local payroll provider or, with an EOR, confirm that the EOR handles payroll, including local social contributions. It must also budget mandatory employer contributions. Setting up local banking is the task that applies only if an entity is used.

Legal's questions to Finance cover what the mandatory contributions are (pension, social insurance, healthcare) and whether the comp model budgets for them. Legal also asks how equity grants will be administered for employees in that country, and whether anyone has modeled employer-side tax withholding at vesting.